# How to Start a Feature with `/feature-dev`

The `/feature-dev` command belongs to Anthropic's Feature Development Plugin and launches its 7-phase workflow for building a new feature. These steps cover the launch and the first two phases.

**1. Run the command.** A description of the feature can follow the command name:

```bash
/feature-dev Add user authentication with OAuth
```

The command also works with nothing after it:

```bash
/feature-dev
```

In both forms, it guides you interactively through the entire process.

**2. Work through Phase 1, Discovery.** The goal here is to understand what needs to be built. The workflow clarifies your request if it is unclear, asks what problem you are solving, and identifies constraints and requirements. The plugin's README gives this sample exchange:

```
You: /feature-dev Add caching
Claude: Let me understand what you need...
        - What should be cached? (API responses, computed values, etc.)
        - What are your performance requirements?
        - Do you have a preferred caching solution?
```

**3. Confirm the summary.** Discovery also summarizes what the workflow has understood and checks that summary with you.

**4. Let Phase 2, Codebase Exploration, run.** The workflow launches 2-3 `code-explorer` agents in parallel. These are the plugin's specialized agents for studying existing code and patterns, and each one covers a different aspect, such as similar features, architecture or UI patterns.

**5. Read the findings.** Each agent returns an analysis along with key files to read. Claude reads all of the identified files to build a deep understanding, and then presents you with a comprehensive summary of what was found.